**When I ask Claude's Analytics Chat a usage question, do I get an actual chart with an explanation, or have I got that wrong?**

You have it right, though a chart is only one of three possible formats. In Analytics Chat, which is part of the Claude Enterprise plan, Claude replies to a question about your organization's usage with a chart, a table or a stat card. A short written summary comes with it, so each reply pairs the data display with some explanatory text. This applies to questions on adoption, spend, seats, connectors or skills.